Scripts can end and calls can close on a Claude Managed Agents (beta) thread even though nothing failed. With async tools, this happens on a workflow run's thread at the point where the server accepts that thread's result. If your client later submits a result for one of the closed calls, be ready for a 400 response, which is possible after the server has archived the run's thread.